"Do I have to rewrite my request?" asks the developer of a pet adoption site. His code already asks Claude for one animal's profile at a time, and he now wants to submit the whole shelter's profiles in one go without redesigning the call.

No rewrite is needed. In a Message Batch, which is a group of Claude API requests submitted together, every item of the `requests` array has two parts. The `custom_id` is an identifier for the item. The `params` object holds exactly the same parameters as a standard Messages API request, so `model`, `max_tokens` and `messages` move over unchanged. With the Anthropic TypeScript SDK:

```typescript
const batch = await client.messages.batches.create({
  requests: [
    {
      custom_id: "dog-biscuit",
      params: {
        model: "claude-opus-5-6",
        max_tokens: 1024,
        messages: [{ role: "user", content: "Write a profile for Biscuit, a beagle." }]
      }
    },
    {
      custom_id: "cat-miso",
      params: {
        model: "claude-opus-5-6",
        max_tokens: 1024,
        messages: [{ role: "user", content: "Write a profile for Miso, a tabby." }]
      }
    }
  ]
});
```